**How to bring a tool into a Small Business plugin skill**

These steps follow the connector map used by the smb-router skill in Anthropic's Small Business plugin (repository anthropics/knowledge-work-plugins). A gate is the connector condition that a skill's connected path depends on.

1. **Check whether the product is already authorized.** One product can appear twice: as the owner's own connector and as the plugin's manifest registration, named `small-business:<name>`. The two count as a single connector, and authorizing either one opens the gate.

2. **Add Microsoft 365 or Salesforce yourself.** Neither is in the plugin's manifest, so the owner adds them as custom connectors. Microsoft 365 is one connector that covers two categories. It counts as "Mail," a category it shares with Gmail, and as "a file store," a category it shares with Google Drive.

3. **Ask for an unlisted tool anyway.** The map describes its lists as "the tested paths, not a wall." When a tool is not listed for the skill, the router goes to `build-connector` first. That skill looks in the connector directory and then makes the connection through Zapier.

4. **Expect the usual approvals.** A newly connected tool joins the skill like any other optional connector and carries the same approval gates.

5. **Let the skill read the call shapes.** Some connectors require parameter shapes that their tool descriptions do not make obvious. These are collected in the shared file `connector-call-shapes.md`, and a skill reads a connector's row there before calling that connector for the first time.